To record why a session ended, a TypeScript Agent SDK application reads `reason` in a hook callback for the `SessionEnd` event. The value is one of the strings in the `EXIT_REASONS` array and is typed as `ExitReason`. The callback's input type is named `SessionEndHookInput`, and narrowing the `HookInput` union on `hook_event_name` exposes the field.

```typescript
function logSessionEnd(input: HookInput) {
  if (input.hook_event_name !== "SessionEnd") return;
  console.log(input.session_id, input.reason);
}
```